The Microsoft 365 connector, once connected, lets Claude search and read without asking by default. If you want to approve each change yourself, such as sending mail or updating a file, review three settings before you ask for a change: **Permission mode**, if your message box has it; the connector's **Tool permissions**; and the approval mode of each scheduled task that uses Microsoft 365. In some settings, such as **Auto**, Claude can send mail and change files without asking first.